Building an "undo" menu for his coding assistant, Dario saved the ID of every user-type message that came through the stream. The menu filled up with dozens of entries for a session in which he had typed only two requests.

Dario is using file checkpointing in the Claude Agent SDK, which backs up files before Write, Edit, or NotebookEdit changes them, and only some of those IDs are restore points. Each prompt that his app sends to start a turn is a checkpoint, and the UUID of that user message, `message.uuid`, is the value to pass to `rewindFiles()` (TypeScript) or `rewind_files()` (Python). User messages that carry tool results have a UUID as well, but that UUID isn't a checkpoint.

His menu should hold two entries, one per prompt he sent. The prompts' UUIDs reach the stream only when the `replay-user-messages` extra argument is set.